**Allow entry or block entry for a short list of methods in Claude Tag?**

When just `GET` and `POST` should reach a host, describe what may pass. A block entry stops only the methods it lists, so the tool for this job is an allow entry whose `match` names the host in `hosts` and puts the two methods in `methods`. One exception remains: a `PATCH` or any other method is still let through when a credential or a second allow entry matches the request. These domain entries live in a Claude Tag Bundle and are managed with the Claude Tag API, a beta for Claude Enterprise organizations only.